**`Request exceeds token limit` when using Skills**

`Error: Request exceeds token limit` appears in the troubleshooting guide of the Claude Skills Cookbook (skills/README.md in anthropics/claude-cookbooks) under the heading "Token Limit Exceeded". The cookbook offers two remedies. One is to break large operations into smaller chunks. The other is to use progressive disclosure, the design in which Skills load in stages, only when needed, to minimize token usage.

```
Error: Request exceeds token limit
```